An engineer maintaining inventory software for a used-bookstore chain asks an agent to restructure the pricing module and open a pull request. She only sees the outcome at the end, and twice the agent has taken an approach she would have redirected early.

The session event stream in Claude Managed Agents addresses this. A session is the running context where the agent works on a mounted GitHub repository, and its event stream lets a developer stream events and steer the agent while it opens the pull request. She can follow the work as it unfolds and redirect it before it finishes. The branch, commit and push steps come from the GitHub MCP server declared on the agent. GitHub access in Managed Agents is in beta on every model and requires the `managed-agents-2026-04-01` header.